When an agent session hangs in riv2025-long-horizon-coding-agent-demo, an archived Anthropic repository, the operator copies the session ID from the GitHub issue comment and ends the run with this command:

```bash
make stop-session SESSION_ID=<id-from-issue-comment>
```

Two views show what a live run is doing. Recent commits on `agent-runtime`, the branch holding the agent's work, can be fetched with `gh api`. Log output is in the CloudWatch group `/aws/bedrock-agentcore/runtimes/<YOUR_RUNTIME_ID>-DEFAULT`, which is queried with `aws logs filter-log-events`.